Last quarter, Siobhan kept Claude read-only in Amplitude by allowing nothing except read requests on a key pair. Now her edtech company is switching to a login-based setup, and she assumes the same guard carries over.

It does not. In Claude Tag, the `GET` method restriction applies only to the key pair of the API key route. With the **Sign in to Amplitude as Claude** route, Amplitude decides what the signed-in user can read and change. That user's roles and project access apply to every request Claude makes through the connector, and Amplitude's MCP tools can create and edit content.

Siobhan therefore sets limits inside Amplitude: she gives the dedicated user the most limited role the channels need, such as Viewer, and adds it only to the relevant projects. If Claude should be limited to read requests, the API key route is the one to use.